On Sunday evening, a history department head realizes he needs a quiz on the industrial revolution for Tuesday. He wants to check the wording himself before any student sees it, and he wants a simple way to pass it to two colleagues.

The Brisk Teaching connector for Claude fits each of those needs, according to its listing in the Claude marketplace. The listing says a user can create interactive student activities, quizzes, standards-aligned lessons and more just by describing what is needed. Brisk then builds the material in the user's account, with easy-to-share links.

For him, that means describing the quiz and letting Brisk build it in his account. The listing says he can edit and refine the result and bring it to students whenever he is ready, so he controls the timing. The links give him something to send his colleagues.